It is late on a Thursday, and a consultant has had Claude build a pricing model in Excel that the client expects by morning. She is tempted to attach it and press send. Down the hall, an accountant wants to drop Claude's reconciliation totals straight into the audit file.

Both are using Claude for Excel, the add-in for Pro, Max, Team and Enterprise plans, and both are about to use it in a way that is not recommended. The add-in is not recommended for final client deliverables without human review, so a person should read through the consultant's model before it goes out. It is also not recommended for audit-critical calculations without verification, so the accountant should check the totals first. When they ask about a workbook, Claude answers with cell-level citations, which show where to look.